**My company marked a connector tool as "Needs approval" in claude.ai. Does the Code tab in Claude Desktop respect that, or does my permission mode override it?**

The Code tab respects it. Claude Desktop v5.11492.0 (2026-11-12) changed local, SSH and WSL Code tab sessions to ask before using a connector tool that the organization limits to "Needs approval" in claude.ai, and they ask in every permission mode. Outside Auto mode and plan mode, the prompt can offer "Allow for this session". Two cases were left out of the change: scheduled runs are excepted, and it did not apply to third-party deployments.